**Q: New to this. I've forwarded port 8400 to my self-hosted Claude Managed Agents server. Do I give the `ant` CLI my normal Claude API key?**

No, the CLI needs the server API key. That key was generated during the Kubernetes install and is stored as `CMA_SERVER__API_KEY` in the `cma-server-keys` Secret. Your Claude API key is the one that the server uses for model calls. With the port forward running in one terminal, set two environment variables in a second:

```bash
export ANTHROPIC_BASE_URL=http://127.0.0.1:8400
export ANTHROPIC_API_KEY=$(kubectl -n cma-server get secret cma-server-keys -o jsonpath='{.data.CMA_SERVER__API_KEY}' | base64 -d)
```

The first line points `ant` at the forwarded port. The second reads the key from the Secret and base64-decodes it. These names belong to a new install, and a server with `earlierNames: true` uses others.